When an agent built on the Claude Agent SDK runs on CI runners, autoscaled workers, or serverless functions, one replica cannot read the transcript files another replica wrote, because they don't share a filesystem. Containers add a second problem: they are ephemeral, so local files may not outlast a restart or redeploy. A third motive is compliance and audit, where transcripts are held in storage that already carries your access controls, encryption, and retention rules. All three needs point to the same feature, a `SessionStore`, which mirrors transcripts to a backend you operate.